**Which skill frontmatter fields work in a Claude Code custom command**

Nearly all of the frontmatter you can write for a Claude Code skill also works in a custom command. For example, `disable-model-invocation: true` stops Claude from invoking the command on its own, just as it does in a `SKILL.md`. Only `name` and `paths` aren't accepted there. The files that follow this rule are command files, which live in the `.claude/commands/` directory.